# Retrospective: what we learned replacing a Claude Enterprise MCP tunnel connect token

This example review covers a team with two installs of the tunnel stack: a Helm cluster whose Secret is written by a secrets tool, and a Docker Compose host.

**Updating the Secret was half the job.** Our tool wrote the new connect token, and we nearly closed the Helm task there. The tunnel client reads its token at startup, though, so the pods needed a restart. We confirmed that the Secret held the new token, gave `tunnel.tokenVersion` a new value (any new value works), and applied it. The task closed when no old pod remained and each new pod was Ready.

**Silence was not failure on the first try.** On Compose we had stored the new token and started a second tunnel client, with the shell variables `OLD` and `NEW` holding the two container IDs. Then we ran:

```bash
sleep 5; docker logs "${NEW:?}" 2>&1 | grep "at capacity" ||
  { docker logs "$NEW" 2>&1 | grep "relay authenticated" && docker stop "$OLD" && docker rm "$OLD"; }
```

It printed nothing and left the old client running, because removal requires `relay authenticated` in the new client's logs and no `at capacity`. The rerun printed `relay authenticated`. Had it come back empty again, or shown `at capacity`, we would have removed the second tunnel client.

**The old token stayed active throughout.** Revoking a token disconnects an install that uses it, so the Owner held off until both installs had switched.

**Action item.** Record each new token's expiry date on receipt, since the client disconnects soon after its token expires.